# Review: four assumptions in a trace processor for Claude spans

A teammate proposed rules for processing OpenTelemetry spans from the Anthropic SDK and the Claude API. Each rule needs a change.

**"Match tool spans on the prefix `anthropic.tool_use`."** That catches one of three names. Tool spans are `INTERNAL` spans called `anthropic.tool_use <tool>`, `anthropic.mcp_tool_use <tool>` or `anthropic.custom_tool_use <tool>`, where `<tool>` is the tool's name and the prefix follows the tool's type. Match all three.

**"Every tool span has a parent."** An SDK tool span takes the application's current span at the moment the tool starts, which is `anthropic.messages.tool_runner` in the Messages tool runner. If nothing is current, it has no parent. It can have children too: the spans that the tool's code starts.

**"An API tool span is always a child of `anthropic.messages.create`."** This holds on the Messages API, where the parent is the span for the request in which the API runs the tool, unless the use comes from code that another tool runs. A `web_search` use from code in the code execution tool nests under that tool's span. MCP client spans likewise nest under an MCP tool's span. In Claude Managed Agents, the parent is the `anthropic.session.turn` span for the turn in which the tool runs. Without async tools, a use that waits for a `user.tool_confirmation` event belongs to the turn that the confirmation starts.

**"Token usage on the request span covers the whole subtree."** Each `anthropic.model_request` span has token usage attributes, and an API request's span totals only the model requests directly under it. A model request nested deeper, such as under a tool span, is outside that total.